**Marking AI use case positions that were never formally reviewed**

Some legal teams have preferences about AI uses but have never formally approved or rejected one. Their stated views should be labeled as such, so the plugin config receives the following note:

```
[POSITIONS FROM INTERVIEW — these reflect stated preferences, not formally reviewed policy. Treat as starting points.]
```

Filling the use case registry (the record that proposed AI uses are triaged against) with generic positions is not allowed. Both directions to Claude come from `cold-start-interview`, the skill that sets up the `ai-governance-legal` plugin in Anthropic's claude-for-legal repository.